**Troubleshooting: tax and VAT IDs in Claude Console**

*No tax or VAT ID field shows up while I'm creating my Claude Console organization.*

The field depends on location. Check first that you have filled in your address information, since the field only appears after that step. It is then displayed only when the address is eligible for tax purposes. An address that isn't eligible produces no field during sign-up.

*The field appeared, but I don't have my ID with me.*

At sign-up, the field for a tax ID or VAT (value-added tax) ID is optional, so you can leave it empty. An ID can be added once the organization has been created.

*My organization already exists and I can't find where the ID is edited.*

The ID is edited on the Organization page of the API Console, which is another name for Claude Console. Its address is platform.claude.com/settings/organization, and you need to be logged in to your API Console account to use it.

*I want to know which tax jurisdiction applies to my organization.*

The tax jurisdiction, meaning the place whose tax rules apply, is determined by the organization's billing address. If the jurisdiction isn't the one you expected, the billing address is the thing to review. The Claude Help Center article "Understanding your billing address and tax calculation" explains how to view or update that address.